To locate each credential of a Claude Enterprise MCP tunnel installed with Helm, run `kubectl -n mcp-tunnel get secrets`. The connect token lives in the Kubernetes Secret `tunnel-connect` and the setup token in `tunnel-setup`. A certificate authority (CA) that you supplied yourself is in `tunnel-ca`, and your own server certificate is in `tunnel-tls`. The CA and server certificate stored by setup are in `mcp-tunnel`. Go by what the listing shows, since replacing a connect token or your own CA changes a Secret's name.